Short greetings and long wedding toasts both come out of a greeting card company's PHP generator, and they need different length limits. The developer wants to submit them to Claude in one go but cannot see where the model name and the limit should be set.

In the Message Batches API, those settings belong to the individual request. With the Claude PHP SDK, `model`, `maxTokens` and `messages` go inside each request's `params` array, which sits next to the request's ID key:

```php
$batch = $client->messages->batches->create(requests: [
    ['customID' => 'req-1', 'params' => ['model' => 'claude-opus-5-6', 'maxTokens' => 256, 'messages' => [...]]],
    ['customID' => 'req-2', 'params' => ['model' => 'claude-opus-5-6', 'maxTokens' => 1024, 'messages' => [...]]],
]);
```

The greeting and the toast each carry their own `maxTokens` this way. The ID stays outside `params` and is spelled `customID` or `custom_id`; `customId` would leave the request without a `custom_id`.